A lab manager who pays for a group's compute hears that an automated proof run may chase a bigger theorem after proving the first. She asks whether it always does so and what stops an unproductive chase.

In the math-proof plugin's siege skill (`/math-proof:siege`), a judge sub-agent decides whether to raise a proved goal to a more significant statement. Its plan brief calls raising "a judgment, not a duty": if nothing clearly more significant looks within reach, the judge concludes on the proved goal.

A raise also has a limit. A wave is one round's batch of queries to workers, and the raising round's own wave counts as the first. If the first two waves aimed at the raised goal yield no proof of it and no new route to one, the judge comes back to the already proved goal at the next plan step and concludes.